The Canva policy of Anthropic's small-business plugin is to always create a new design and never edit one that already exists. After a skill creates a Canva Doc, it names the doc by opening a transaction with `read-design`, applying a single `update_title` operation in `edit-design`, and committing. The title combines the page title, the business and the date, so that separate runs never collide.